A scaffold limitation is a constraint in the setup around the model that lowers a Claude API eval score while looking, from outside, like a capability gap. Typical examples are a missing tool, a tight step budget, a retry policy that gives up early, and a template that drops context. Where practical, attribute the result by varying the scaffold with the model held fixed, or by varying the model with the scaffold held fixed.